**Worked example: reading a cited Claude answer block by block**

A Messages API request to `claude-opus-5-6` carries a `search_result` block (your own text with a source and title) with citations enabled, plus a question about authentication. The start of the reply can look like this:

```json
{
  "role": "assistant",
  "content": [
    {
      "type": "text",
      "text": "All API requests must include an API key in the Authorization header. Keys can be generated from the dashboard.",
      "citations": [
        {
          "type": "search_result_location",
          "cited_text": "All API requests must include an API key in the Authorization header. Keys can be generated from the dashboard. Rate limits: 1000 requests per hour for standard tier, 10000 for premium.",
          "source": "https://docs.company.com/api-reference",
          "title": "API Reference - Authentication",
          "search_result_index": 0,
          "start_block_index": 0,
          "end_block_index": 1
        }
      ]
    },
    {
      "type": "text",
      "text": "\n\nTo set this up from scratch, you'll need to "
    }
  ]
}
```

Start with the layout. The answer is divided into separate `text` blocks. The first uses the search result and so holds a `citations` array. The second only leads into the next statement and has none.

Next, the citation. Its `type`, `"search_result_location"`, is the fixed value for search result citations. Alongside it sit `cited_text`, `source`, `title`, `search_result_index`, `start_block_index` and `end_block_index`. The URL and the heading "API Reference - Authentication" were supplied in the request and come back as `source` (a string) and `title` (a string or null).

Finally, compare the answer text with `cited_text`. The quotation ends with rate limits, which the cited answer block never mentions. That sentence was in the same input text block, and `claude-opus-5-6` cites blocks whole, never part of one. Moving the rate limits into a second text block of the result's `content` would let the authentication citation leave them out.